A developer named Tomasz built an onboarding script for a retailer's support center. It looks up one agent's record, and now his manager wants a page showing every agent. Will the permission he already has cover the full roster?

According to `granular-scopes.md`, the scope reference in the Zoom plugin for Claude in Anthropic's knowledge-work-plugins repository, the roster call has its own scope. An OAuth scope is the permission string an API call needs. In Zoom Contact Center, listing users' profiles takes `contact_center:read:list_users:admin`, while getting one profile takes `contact_center:read:user:admin`.

The other single-profile calls follow the `user` pattern. Creating a profile needs `contact_center:write:user:admin`. Updating a profile or a user's status needs `contact_center:update:user:admin`. Deleting a profile needs `contact_center:delete:user:admin`. Tomasz adds the list scope and keeps the single-profile read scope for individual lookups.